**Why a retried webhook delivery is safe on Vercel**

Claiming a work item is atomic on the server, so the Vercel self-hosted sandbox quickstart from anthropics/claude-quickstarts does not depend on catching every repeated webhook delivery. That matters because a retry may be served by a different Vercel function instance than the original. The quickstart still filters repeats on a best-effort basis, with separate "handled" and "in flight" records kept in each instance's memory. The key for this in-memory deduplication is the event ID.